Four areas of work, namely CI/CD (continuous integration and delivery), GitOps (Git-based operations), security, and FinOps (cloud cost management), can be handled "all through conversation" with Claude, according to one Claude marketplace listing. That listing describes the coverage as numerous resource types spread across those areas. The plugin it describes is Harness, which works on the Harness Platform.